On Helm, when can you run the tool call test after moving an MCP tunnel in Claude Enterprise to a certificate authority (CA) that setup added? Two things must be true, in order. First, an Owner has compared the printed CA fingerprint with the added CA and found that they match; a mismatch means revoking nothing and replacing the CA that setup created. Second, the count of old pods has reached zero. Research preview tunnels in claude.ai follow this sequence only on release 3.0.0 or later.